Amara manages client accounts at a design agency and spends most of her day in a Slack channel shared with a customer's team. She wants Claude's help drafting a project update there, so she types `/invite @Claude` in the channel's message box. Slack tells her she can't add apps to this channel.

That response points to the kind of channel she is in. When Slack refuses to add apps after `/invite @Claude`, the channel is either a Slack Connect channel, meaning one shared with another company, or a guest-restricted channel.

The way forward with Claude Tag, the product behind `@Claude` in Slack, is to try an internal channel instead. Amara opens one of her agency's own channels, runs `/invite @Claude` in its message box, waits for "Claude was added to #channel", and mentions `@Claude` with her request.